The `configs` array of the agent toolset is where Claude Managed Agents (beta) holds web tool settings. Its `web_search` and `web_fetch` entries take the same `allowed_domains`, `blocked_domains`, `max_content_tokens`, and `user_location` fields as the Messages API, set one time instead of on every request. C# and Go spell the array `Configs`. Three Messages API fields are unavailable: `max_uses`, `citations`, and `cache_control`.